# Troubleshooting: a Claude plugin is missing from Claude Code

**Symptom.** A plugin (a package of skills, connectors, and sub-agents) was added in Claude on the web or in Claude Desktop, but it does not show up in Claude Code in the terminal.

**Expected behavior.** Such plugins are stored in the Claude account rather than on a computer, so they follow the user to chat, Claude Cowork, and Claude Code under the same account. Both the plugins a user installed and those the organization distributed to the user sync to Claude Code. Once synced, a plugin runs in full on the user's computer: skills, sub-agents, hooks, and MCP servers.

**Checks**

1. *Version.* Sync needs Claude Code v2.1.273 or later.
2. *Sign-in method.* Claude Code must be signed in with the Claude account that holds the plugin. Nothing syncs under an API key sign-in, or when Claude Code runs on a cloud provider such as Amazon Bedrock.
3. *Timing.* Plugins sync once each time Claude Code starts. A plugin added in the middle of a session arrives at the next start.
4. *Older login.* If the sign-in happened on an older version, sync begins within a few hours. Running `/login` again starts it right away.
5. *Settings.* When `syncClaudeAiPlugins` is set to `false` in Claude Code settings, plugins do not sync.

**Related report: "My changes in Claude Code never reached the web."** The sync goes in one direction only. It reads from the Claude account and never changes anything there.

**Opposite problem: unwanted plugins in the terminal.** Set `syncClaudeAiPlugins` to `false` in Claude Code settings to stop the sync.